A site reliability engineer at a streaming service wants to see how the developers' coding sessions are being used, on the same dashboards as everything else. Right now she collects rough numbers through a monthly survey.

Claude Code produces OpenTelemetry metrics and logs, and Claude Desktop on 3P can route those from Code sessions to her organization's own collector. Four configuration keys do this: `otlpEndpoint`, `otlpProtocol`, `otlpHeaders` and `otlpResourceAttributes`.

All four are always-applied keys, passed directly to the Claude Code process as environment variables or launch options. They take effect on every Code session, and they cannot be overridden by user-level Claude Code settings or by a separately deployed `managed-settings.json`. She sets them in the desktop configuration, with no need for each developer to set up the export.